**I'm thinking of having Claude send a batch of messages for me and reorganize some important files while I go get lunch. Fine to just leave it?**

Stay and watch that one. In unified Claude, where chat and Cowork share a conversation, work with real consequences calls for supervision, and sending messages on your behalf and changing important files are both examples of it. Watch the task as it runs and review what Claude does.

You aren't locked out once it starts: you can stop Claude or redirect it while it works. Check the permission mode beforehand as well, since **Auto** lets Claude keep going without asking about each step and can be the default on Pro, Max, Ultra, and Team plans.